**Before I ship a Claude API request that has both block-level cache markers and the request-level `cache_control` field: what can make it fail?**

Combining them is supported, and two conditions return a 400.

1. **No slot left.** A request has 4 cache breakpoint slots, and the top-level field (automatic caching) needs one. If explicit markers already hold all 4, the request is refused. Three explicit markers plus the top-level field fit.
2. **Conflicting lifetimes on the last block.** If the final block carries an explicit marker whose TTL differs from the top-level field's, say `ttl: "1h"` on one and the 5-minute default on the other, you get a 400.

An explicit marker on the last block with a matching TTL is accepted, though it makes automatic caching a no-op. Separately, models or platforms without automatic caching reject the top-level field altogether.